# Editing exercise: writing accurate sentences about Claude API retention

Each draft sentence below overstates or blurs how the Claude API handles data. The revision states the rule with its conditions. ZDR is zero data retention, and PHI is protected health information.

**Draft:** "With ZDR, Anthropic never keeps anything."
**Revision:** "Under ZDR, our prompts and Claude's responses are not stored at rest after the API response is returned, except where needed to comply with law or combat misuse."

**Draft:** "HIPAA readiness is ZDR under another name."
**Revision:** "Under HIPAA readiness, data can be retained, with safeguards that protect PHI. It covers a different feature set from ZDR, so we check each feature against the arrangement we hold."

**Draft:** "Safety flagging only affects customers on standard terms."
**Revision:** "Even with a ZDR or HIPAA arrangement in place, Anthropic may retain data that the law requires it to keep or that its automated trust and safety systems have flagged. For a flagged chat or session, inputs and outputs may be retained for up to 2 years."

**Draft:** "Getting HIPAA-ready access always takes a sales call."
**Revision:** "An eligible organization can enable HIPAA readiness in the Claude Console. An organization admin reviews and executes Anthropic's standard BAA (business associate agreement) on the Data privacy page, `platform.claude.com/data-controls/privacy`. An organization that requires a negotiated BAA contacts the Anthropic sales team."

**Draft:** "Any developer can switch it on."
**Revision:** "A person who can't open the Data privacy page or find the option asks an organization admin to enable HIPAA readiness."